# Get Chat Project Usage: an endpoint in the Claude API's beta organization analytics

The Claude API reference on platform.claude.com has a beta group of organization analytics endpoints. One page in that group, titled Chat, documents an operation named Get Chat Project Usage. Its method and path are:

```
GET /v1/organizations/analytics/apps/chat/projects
```

The path moves from the general to the specific. After the `/v1` prefix come `organizations` and `analytics`, then `apps/chat`, and finally `projects`, which is the unit that the endpoint reports on.

Anthropic describes the operation in one sentence: "Get per-project activity for a given day, with cursor-based pagination." That sentence settles three things about the endpoint.

The first is the breakdown. Chat activity is reported per project, meaning that the results are divided by project.

The second is the time span. The activity that comes back belongs to one given day.

The third is delivery. Pagination means that a list of results is split into pages, and a cursor is a marker of position in that list, used to continue from where an earlier page stopped. Get Chat Project Usage pages through its results with cursors.

The operation is documented under the beta portion of the API reference, at `https://platform.claude.com/docs/en/api/beta/organization/analytics/apps/chat`.